Owen, an office manager at a tutoring company, has just saved the Stripe setup for Claude and wants proof that it works before telling the billing staff. His first idea is to ask about a real customer's subscription and judge from the answer.

Claude Tag offers a more direct check for the Stripe connector. Owen goes to a channel where the connector is on, starts a new thread, and sends:

```text
@Claude what can you access from this channel?
```

Claude replies with a list, and Stripe appears in it once the connector is live.

Both conditions count. The channel must be one where the connector is on. The thread should be new, because new threads pick up the connector on their own, while in an existing thread Owen would have to ask Claude to use Stripe by name.